**Writing test cases for a Claude app with web search. Which questions should I expect to hit the web?**

Pick questions whose answers are current, changing, or outside the model's training data. With the Claude API's web search tool in the request, a supported model such as Claude Opus 5.6 searches for four broad kinds of request:

1. Recent events, news or announcements.
2. Live numbers: current prices, rates, scores or statistics.
3. Facts about specific organizations, people or products that might have changed.
4. Direct instructions to search or to look something up.

Asking for today's share price of a company falls under the second kind, and a prompt that opens with "Look up" falls under the fourth. Your system prompt can shift how readily the model searches, so run the tests with the one you will ship.